A surf school franchise has a tidy printout of Claude's settings for its gear-rental channel on Slack: model, instructions, guest policy. The owner asks why it says nothing about which connectors or repositories Claude can use there.

That access comes in Claude Tag Bundles, named sets of access such as connectors and repositories. A channel read in the Claude Tag API (beta, Claude Enterprise organizations only) doesn't reveal them, and there is no endpoint that lists the Bundles of one channel or one workspace.

The developer has to work from the other end. Call List Bundles, list each Bundle's targets (its attachments to channels and workspaces), and keep those that name the channel or its workspace. The result is still partial: targets don't show all of Claude's access. Bundles attached elsewhere, such as to the organization's Slack defaults, have to be checked in claude.ai.